# Memo to a budget owner: re-forecasting for Claude Haiku 5.5

**Subject:** Spend and capacity when our Messages API workloads leave Claude Haiku 4.5

Last quarter's forecast was built from token counts measured on Claude Haiku 4.5, and those counts do not describe Claude Haiku 5.5. Tokens are the units in which text and images are measured. Three things move the numbers:

1. **Text.** An unchanged prompt is counted as more tokens on Claude Haiku 5.5, approximately 30 percent more, with the exact increase depending on the content.
2. **Images.** Large images use more visual tokens, and that raises cost.
3. **Thinking.** On Claude Haiku 5.5, a request with no `thinking` parameter runs with adaptive thinking. Services that set a fixed budget with `thinking: {"type": "enabled", "budget_tokens": N}` must switch to `thinking: {"type": "adaptive"}`, because the old value returns a 400 error.

Engineering should therefore recount every prompt with `model` set to `claude-haiku-5-5`, review each `max_tokens` limit, and recompute cost estimates from the new counts and the new model's prices.

Capacity is a separate line item. If the organization holds a Priority Tier commitment on Claude Haiku 4.5, it will not follow the traffic, since Priority Tier is unsupported on Claude Haiku 5.5. Capacity for the new model needs its own plan.

To size the engineering effort before approving it, ask a developer to have Claude report the breakages without touching any files:

```text
/claude-api list what breaks moving to claude-haiku-5-5. Don’t edit code.
```

Once the work is approved, a second command carries out the migration on an existing project:

```text
/claude-api migrate this project to claude-haiku-5-5
```